**Q: I'm fairly new to all this and mostly edit .cs files. If I add the C# LSP plugin to Claude Code, what does it actually let me do with them?**

According to its listing in the Claude plugin marketplace, the C# LSP plugin enables five capabilities for .cs files, which are C# source files. You get intelligent code completion, real-time diagnostics that report problems in the code, and symbol navigation for moving among named elements such as classes and methods. The other two are hover documentation and refactoring, which means restructuring existing code. These capabilities come from csharp-ls, the Roslyn-based C# language server that the plugin integrates into Claude Code.